Jonas operates the Gateway that his company's Claude traffic passes through. A homegrown client began receiving 400 errors after an update. Looking at its requests, he finds that it sends the model as a number from an internal lookup table.

The cause is stricter validation of the Gateway's `model` field. Claude Code 2.1.221 (August 4, 2026) changed it so that non-string values are rejected with a 400 instead of being forwarded. Before that release, the Gateway passed such values along.

The fix belongs in the client: `model` has to be a string, such as the model ID for Claude Opus 5:

```
"model": "claude-opus-5"
```

Any other non-string value in that field is turned away with the same 400.